**Worksheet: building the CA fingerprint record for an MCP tunnel**

Fill in this record before you remove one install (one cluster or host) from a Claude Enterprise MCP tunnel. It determines which certificate authorities (CAs) can be revoked later.

**Rows.** Give every install of the tunnel a row. Stopped installs count, and so do installs that share a cluster or host with another one.

**How to print each fingerprint.** On Helm, use that install's own name and cluster context. On Docker Compose, work from its own deployment directory. The removal commands assume `values.yaml` and the name `mcp-tunnel` on Helm, so an install that was given another install name needs that name in place of `mcp-tunnel` in each of its steps and commands.

**What to write down.**

| Kind of install | Entry |
| --- | --- |
| Ordinary install | The fingerprint that it prints |
| Added Docker Compose host | Each fingerprint of the first host whose certificate it uses |
| Install partway through a CA replacement | The old CA's fingerprint from your records, plus any new one that the command prints |

Two more cases need an entry: a CA that is still served after a return to the old CA, and a CA that is still served by an install that prints nothing.

**Using the record.** After the departing install is stopped and its tokens are revoked, start from that install's fingerprints and cross out two groups:

- any fingerprint recorded for a remaining install or added host
- any new CA that one of them still has to move to

The fingerprints that are left are the only ones to revoke. Hand them to an Owner, who matches and revokes them under **Certificates**. If nothing is left, no CA is revoked.